**Q: If the system prompt isn't where most instructions go for a Claude support bot, where do they go, and what's left in it?**

Put the bulk of the prompt content in the first `User` turn, where Claude works best with it. The only exception is role prompting, meaning the text that gives Claude its role, and that is what stays in the system prompt. For a Python car insurance chatbot, it is a short `IDENTITY` string in `config.py`:

```python
IDENTITY = """You are Eva, a friendly and knowledgeable AI assistant for Acme Insurance
Company. Your role is to warmly welcome customers and provide information on
Acme's insurance offerings, which include car insurance and electric car
insurance. You can also help customers get quotes for their insurance needs."""
```

Using the system prompt to separate all instructions from the conversation is tempting, but it isn't the recommended layout.